**Q: How do I get rid of an MCP task and its stored output once I'm done with it?**

Under SEP-1686 (Tasks), the Model Context Protocol proposal created 2025-10-20, the requestor (the client or server that sent the original request) sends `tasks/delete`, which explicitly deletes the task and its associated results:

```json
{
  "jsonrpc": "2.0",
  "id": 6,
  "method": "tasks/delete",
  "params": {
    "taskId": "786512e2-9e0d-44bd-8f29-789f320fe840",
    "_meta": {
      "modelcontextprotocol.io/related-task": {
        "taskId": "786512e2-9e0d-44bd-8f29-789f320fe840"
      }
    }
  }
}
```

The response `result` contains only `_meta`, repeating the same task ID:

```json
{
  "jsonrpc": "2.0",
  "id": 6,
  "result": {
    "_meta": {
      "modelcontextprotocol.io/related-task": {
        "taskId": "786512e2-9e0d-44bd-8f29-789f320fe840"
      }
    }
  }
}
```

The receiving party may accept or reject a delete request at its discretion. SEP-1686 is a historical record of the experimental tasks feature in the `2025-11-25` specification, so the current MCP specification holds the authoritative requirements.